The agent ID, given alone or together with a version, decides which definition a Claude Managed Agents session runs. With just the ID, the session uses the agent's latest version. With the ID plus a version, the session stays on the version it named. This matters for agents managed by the Anthropic Terraform provider through the beta `anthropic_beta_agent` resource, because every change to such an agent publishes a new version.